A front-end developer is building product cards and metric panels that an agent asks to display. He fears a card could show a product, order or figure that the agent never retrieved.

The reference agents in anthropics/commerce-agents handle a UI component in three steps. The component is validated. Its products, orders, metrics or changes are then joined from the session's provenance records, which hold what the session has actually read. Any id without provenance is dropped and reported. The logic is in `run_presentation` in `commerce_common/presentation.py` and in each role's `enrichment.py`, one for the shopping agent and one for the merchant agent. If the agent names four products and one of them was never read in the session, that id is left out and the drop is reported. The commerce-ui-tools skill in the commerce-builder plugin covers these components further.